**How to Run data-consolidate with Only Files or Only Connectors**

The data-consolidate skill in the Claude for Manufacturing plugin joins plant data into one dataset and a data quality report. It can be started with a request such as "pull the data together." A plant does not need both kinds of input, because the skill counts a file-only run and a connector-only run as complete outcomes.

**With an export folder and no connector**

1. Ask for the consolidation. The skill works from the export folder alone.
2. Choose the scope if the folder is large. Faced with three months of daily files, Claude is told to offer the latest or a date range, and never to read everything by default.
3. Read the top of the output first. An export that has gone stale by weeks is reported there prominently, not in a footnote.
4. Look for the statement of which sources were file-sourced.

**With live connectors and no files**

1. Give the date window when asked, unless Claude takes it from the plant context.
2. The skill pulls the ERP (NetSuite or Infor M3) and any live CMMS (maintenance system) connector for that window.
3. Expect the tabs those connectors can fill: parts, production work orders, sales orders, inventory, assets, purchase orders and maintenance work orders.
4. Read the freshness banner, which shows how current the sources are, as connector timestamps. No export cadence applies, and the output states that every source was connector-sourced.
5. Expect mismatches only for keys present on both sides of a connector. A mismatch is a key that fails to match across sources, and the skill forbids inventing ones shaped like MES (manufacturing execution system) data when no MES file existed.